**Q: Kinds of MCP server a Claude Code plugin can use? And how does the config differ?**

The mcp-integration skill in Anthropic's plugin-dev toolkit describes four types of Model Context Protocol (MCP) server for Claude Code plugins:

- stdio runs as a local process.
- SSE (Server-Sent Events) is set with `"type": "sse"`.
- HTTP (REST API) is set with `"type": "http"`.
- WebSocket (real-time) is set with `"type": "ws"`.

The configurations fall into two shapes. The skill's stdio examples have no `type` field and use `command`, `args` and `env` to describe the process to run. SSE, HTTP and WebSocket entries each combine a `type` with a `url`, as in this SSE example:

```json
{
  "hosted-service": {
    "type": "sse",
    "url": "https://mcp.example.com/sse"
  }
}
```